**Three ways a response can go**

Filling a large themed grid takes a crossword publisher's solver minutes. The first version of its Python agent knew two outcomes, tool call or finished, so it quit while grids were pending and sometimes ran half-written calls. With async tools on the Messages API, slow calls get a `"running"` result first and a final one later. Anthropic's Python loop for `claude-opus-5-6` prints each response's `text` blocks and then tells three cases apart:

```python
if response.stop_reason not in ("tool_use", "end_turn"):
    return
calls = [block for block in response.content if block.type == "tool_use"]
```

1. Any other `stop_reason` ends the loop, and the response stays out of `messages`. One example is `max_tokens`, which can cut a tool call short.
2. An empty `calls` list means that Claude ended its turn, so the loop waits for late results from running calls.
3. Otherwise, the loop answers the calls.